**Setup repairs for MCP tunnels in Claude Enterprise**

Setup repairs for an MCP tunnel in Claude Enterprise include running the tunnel's setup again and revoking a certificate authority (CA). Both actions are meant only for cases where a procedure step or a fix directs you to them. For the work done in claude.ai, an Owner, meaning a user with the Owner or Primary Owner role, opens the tunnel's page from **Organization settings > Tunnels** at https://claude.ai/admin-settings/tunnels.